A sales director asks the company's product counsel whether the team may let AI score incoming leads automatically. Counsel remembers that legal already decided this exact question and wants that decision applied.

The use-case-triage skill in the ai-governance-legal plugin, part of Anthropic's claude-for-legal repository, handles this in Step 2, the registry lookup. Counsel runs:

```
/ai-governance-legal:use-case-triage "Sales team wants to score leads with AI automatically"
```

The skill directs Claude to check the use case registry, the company's record of AI uses and their classifications, for a direct or close match. The registry lives in `~/.claude/plugins/config/claude-for-legal/ai-governance-legal/CLAUDE.md`. When an entry matches directly, Claude applies it. The skill treats the registry as authoritative, because generic AI ethics reasoning is not a substitute for what this company has actually decided. The output remains a draft for attorney review.